An auction house's catalog-writing tool lets consignors unlink their Claude organization. Its developer labels every failed unlink "temporary outage" and replays the saved request unchanged.

At the revocation endpoint of Claude Platform OAuth, which is in beta, three statuses call for a retry with backoff, but they have different causes:

| Status | Meaning | Response |
| --- | --- | --- |
| `429` | Too many failed requests came from your IP address | Retry with backoff. |
| `500` | `auth.claude.com` failed to process the request | Retry with backoff. Contact support or your account team if it keeps happening. |
| `503` | The request didn't finish | Retry with backoff, using the same parameters and a new client assertion. |

The client assertion is the short-lived JWT that your identity provider signs to authenticate the app. After a `503`, the tool should get a fresh one and keep the other parameters as they were.